**Project activity seems to be missing from `chat_metrics` on some days**

*So I filtered the user activity report to one project, and a colleague who I know was chatting in there all Tuesday doesn't show up in `chat_metrics` for that day. Did the data get dropped?*

Look in `chat_cowork_unified_metrics.chat`. When List User Activity (`GET /v1/organizations/analytics/users`, Claude Enterprise plan, `read:analytics` scope) has a `project_id` filter, the place where a member's activity lands is decided day by day. On any day the member sent a chat message in Chat and Cowork unified, all of their project activity for that day is counted in `chat_cowork_unified_metrics.chat` instead of `chat_metrics`. A project report should therefore read both objects, since the same person can appear under one on some days and the other on other days.